To exempt a whole domain and its subdomains from the proxy, write it with a leading dot: `.example.corp` covers `example.corp` as well as `api.example.corp`. Without the dot, `example.corp` is an exact match and leaves `api.example.corp` on the proxy. To exempt a host on a single port, write the entry as `host:port`. The Claude Code engine that runs sessions in Claude Desktop on 3P applies these rules when it reads `NO_PROXY`.